A ferry operator's trip assistant opens each chat with two pre-loaded route notices, then lets Claude call a timetable tool that returns three more passages. A citation points to position 3, and the code looks up item 3 in the tool's list, which ends at position 2.

The number belongs to a different list. With `search_result` blocks on the Claude Messages API, a `search_result_location` citation's `search_result_index` is a 0-based integer counted over all `search_result` blocks in the request, in order of appearance, across every message and tool result. It does not restart per message or per tool call.

Here the route notices in the user message are 0 and 1, and the timetable passages are 2, 3 and 4. Index 3 means the tool's second passage. The fix is one flat list of every search result in the request, built in the order they are sent.